With both an API key and an access token in the environment, the `ant` CLI and Anthropic SDKs (Python, TypeScript, C# and Go among them) send the API key. Admin API requests for customer-owned storage in Enterprise Frontier Safeguards (EFS, beta) need an access token with the `org:admin` scope. The fix is to clear `ANTHROPIC_API_KEY` and place the token in `ANTHROPIC_AUTH_TOKEN`:

```bash
unset ANTHROPIC_API_KEY
export ANTHROPIC_AUTH_TOKEN="token-with-org-admin-scope"
```